**Claude Opus 5.6 and computer use tool versions**

Claude Opus 5.6 accepts the `computer_toolset_20260801` toolset but neither of the earlier beta versions of the computer use tool, `computer_20251124` and `computer_20250124`. An integration built on one of those has to be upgraded before its requests are pointed at this model. The migration steps, such as dropping the beta header, rewriting the `tools` entry and updating the agent loop, are made together and not one at a time. No upgrade is forced while the integration stays on a model listed for its own version, where it works without changes.